**Which Keycloak setting validates `agent_id`?**

*Searched the admin console. Nothing.*

No such check runs, because Keycloak ignores `agent_id` in grants from a self-hosted Claude Managed Agents deployment. Users fill that gap: every agent, and every subagent too, is represented by a Keycloak user of its own.

Create the user without any group. Then open its **Identity provider links** tab and link the provider that you added for the deployment, using two values:

* **Username:** the agent ID
* **User ID:** the `sub` of that agent's grants

The two fields hold different values, so don't paste the bare agent ID into both. The `sub` is a longer string that starts with `wimse` and ends with the agent ID.